**Q: Which plays in the AI-native SDLC playbook can we start on today, with nothing else in place?**

Six plays in Claude Academy's AI-native SDLC (software development lifecycle) playbook have no prerequisites, and any of them can be your first:

- Plan: Capture as intent.md
- Build: Claude Code plan mode as the default starting point
- Build: The CLAUDE.md
- Build: Skills as institutional knowledge
- Test: Give Claude a feedback loop
- Deploy: Hooks as approval gates

Three of the six belong to Build, while Plan, Test and Deploy contribute one each. Design and Maintain have none on this list. These six form the top row of the playbook's dependency graph. Because the plays are modular, pick according to what your organization needs most.